`includeInherited` in Java and PHP, `IncludeInherited` in C# and Go, and `include_inherited` in a raw request are one query parameter of the Claude Tag API, a beta for Claude Enterprise organizations only. Any `GET` request that returns Slack channels or workspaces accepts it. With the default, `false`, the response's `settings` show what that channel or workspace stores. With `true`, they show the values that apply after inheritance, which is how a channel takes settings from broader levels such as its workspace and the organization's Slack defaults.